Lena leads a small data team and wrote one line into the Claude Code settings so that everyone works on Sonnet 5:

```json
{
  "model": "claude-sonnet-5"
}
```

A week later an analyst is on a different model, having changed nothing but a menu choice. That is expected. Claude Code's `model` setting is an initial selection, not enforcement: it decides which model is active when a session starts. Users can still open `/model` and pick Default, and Default resolves to the runtime default no matter what `model` says.

To reach the Default option, Lena needs managed settings that apply to it. `enforceAvailableModels` extends the `availableModels` allowlist to Default. The version-blocking keys `deniedModels` and `availableModelsMatch`, which require Claude Code v2.1.283 or later, apply to Default as well.